A chief of staff has inherited audit preparation from a departing colleague. Everything lives in one long document, and he wants a sensible way to divide it.

The compliance-tracking skill in Anthropic's Operations plugin offers a structure of four components: control inventory, audit calendar, evidence management and gap analysis. Each one answers a different question. The control inventory maps controls to framework requirements and records their owners. The audit calendar holds dates and deadlines. Evidence management records what evidence each control needs, where it is stored and when it was last collected. Gap analysis compares requirements with the current state. The chief of staff can sort the inherited document into these four parts, the same ones the skill sets out for Claude under the heading "Compliance Tracking Components".